**I thought any parameter change wiped the entire Claude API prompt cache. Is it really all or nothing?**

It is tiered. Prompt caching has three tiers, the tools cache, the system cache and the messages cache, matching the render order `tools` -> `system` -> `messages`. A change invalidates its own tier and the ones below it, while earlier tiers survive.

Changing `tool_choice` or message content costs only the messages cache. Editing the system prompt costs the system and messages caches and leaves tools cached. Changing tool definitions or switching models invalidates all three. Changes to `thinking` or `effort` always invalidate messages, and whether they also reach tools and system depends on the model.